A Slack channel member can get a plugin added to Claude Tag by asking Claude for it, in the channel itself or on the channel's Configure page, provided the plugin is available to the organization. The request alone changes nothing: Claude puts forward a proposal and waits until someone in that channel selects **Confirm**. This route is closed when **Channel member edits** is set to **Block**.